**Custom skills are missing, but not deleted**

Olivia, a sales operations lead, built several custom skills while her company was on the Claude Team plan. After the migration to Enterprise she can't find them, and she has blocked out an afternoon to rebuild them from memory.

She can cancel that afternoon. Skills are off by default on Enterprise plans, but the underlying data is preserved even when a capability is turned off. Her custom skills were not deleted during the migration and remain in the organization. When an admin re-enables skills on the Enterprise plan, the previously created custom skills become available again.

Other default-off capabilities behave the same way: turning the setting back on restores access to existing content rather than starting from scratch. Olivia's only task is to ask an admin to turn skills on.